The doc-coauthoring skill, Anthropic's section-by-section writing workflow for Claude in the anthropics/skills repository, has a key instruction to include when the first section is drafted. Claude asks the user to indicate what to change instead of editing the document directly. The stated reason is that this helps Claude learn their style for future sections. One example request given is "Make the third paragraph more concise".